**My understanding is that Claude can't place a call through the Vapi connector without my OK, and that the person who answers is told it's an AI. Correct?**

Both points match the Vapi plugin's listing in the Claude marketplace. Vapi is the plugin for building, testing and managing Vapi voice AI agents from Claude, and the connector is one of its components. The listing's wording is: "Calls through the connector need your approval and open by saying an AI assistant is calling on your behalf". That sets two conditions for connector calls. You have to approve the call, and the call begins with a statement that an AI assistant is calling for you, so the disclosure comes at the opening.